**No orchestration program from the developer**

Running many agents in stages and merging their results would normally mean writing a scheduler of one's own. In Claude Managed Agents (beta), the agent can produce that program itself and leave it to the server, which executes it in the background. Nothing obliges the agent to wait: it may pick up another task or finish its turn before the job completes. The agent-written program is a workflow, its execution on the server is a workflow run, and the feature as a whole is named dynamic workflows.